Continuing the deployment of a Claude Enterprise MCP tunnel, once its HTTP forward proxy is configured, means picking the first of four cases that fits the install:

1. **A failed setup:** run setup again.
2. **A new install begun with the steps to add a cluster or host:** resume Add a cluster or Add a host where you stopped.
3. **Any other new install:** follow the Helm or Docker Compose setup from its start, or from where you stopped.
4. **A running stack:** apply the change.

The first and last cases have follow-up work, including revoking any setup token and checking that the tunnel client uses the proxy.